A computer with no Claude Enterprise sign-in can still run Claude Code using credentials supplied another way, but the organization's HIPAA configuration won't be applied to those sessions. That configuration needs a Claude Enterprise account connecting directly to the Claude API. Two credential mechanisms are marked ineligible under this no-sign-in condition: `ANTHROPIC_AUTH_TOKEN` and `apiKeyHelper`.